**Five minutes of prompt cache works great for my Claude chat app. Why does everyone say to go longer once I switch to batch processing?**

The reason is how long batches run. Requests sent through the Message Batches API commonly take between 5 minutes and 1 hour to complete. That range begins right where the default 5-minute cache lifetime (TTL) ends, so a cached prefix can expire before the requests that need it are processed. Writing the shared prefix to the 1-hour prompt cache first, with a one-request batch, and then submitting the rest is typically better than relying on the 5-minute cache. Pricing differs between the two: 1-hour writes cost 2x base input tokens, while 5-minute writes cost 25 percent more than base. Batch cache hits remain best-effort.